**Sample servers in a new MCP Inspector web catalog**

`filesystem-server-default`, `everything-server-default`, and `example-server-default` are the three sample entries that the Model Context Protocol (MCP) Inspector's web backend writes when it seeds a new catalog, the Inspector's writable server list. The first two are stdio servers started with `npx`, and the third is a `streamable-http` URL. They exist so that a first launch has something to connect to immediately.

```json
{
  "mcpServers": {
    "filesystem-server-default": {
      "type": "stdio",
      "command": "npx",
      "args": ["-y", "@modelcontextprotocol/server-filesystem", "/tmp"]
    },
    "everything-server-default": {
      "type": "stdio",
      "command": "npx",
      "args": ["-y", "@modelcontextprotocol/server-everything"]
    },
    "example-server-default": {
      "type": "streamable-http",
      "url": "https://example-server.modelcontextprotocol.io/mcp"
    }
  }
}
```